# What each missing input costs the hours step

The hours step of the `quote-build` skill, part of Anthropic's Claude for Manufacturing plugin, places each operation's machine hours on a ladder: rung 1 routing, rung 2 closed-job actuals, rung 3 geometry-derived, rung 4 first principles. Five of its inputs are compared below.

| Input | Location | Effect of absence |
|---|---|---|
| Routings | `routings` tab of consolidated dataset v4, or a routing file | Rung 1 does not exist, stated per part |
| Operation actuals | `operation_actuals` tab of dataset v4, or an actuals file | Rung 2 does not exist, stated per part |
| Geometry estimate | Follows `shared/contracts/geometry-estimate.md`; produced at step 7 of `rfq-to-quote` or typed by the estimator | Rung 3 does not exist; the internal sheet records that the design step did not run, and the reason |
| `Machine classes` table | `### Machining data` in the `## Plant context` block | Rung 3 setup is unavailable from the plant |
| `Cutting data` table or `Fusion tool library: <name>` line | Same section | CAM path falls back to library feeds; feature path cannot compute a cut time |

The first three inputs each supply a whole rung, so losing one removes that rung and the skill reports the loss.

The last two support rung 3. The machine-class table has the columns Machine class, Work centers, Cell, Setup hours, Tool change min and Basis. Its absence is named, and the estimator can rescue the operation by supplying the setup; otherwise it falls to rung 4. The cutting-data table holds Material, Tool class, SFM, Chip load ipt and Basis. When both it and the tool-library line are missing, every operation from the CAM path is tagged `fusion_default` and ranks at rung 4.